To end a spoken conversation with Claude in a browser or in Claude Desktop, click "Stop" in the chat window's lower right corner. Until that click, the session keeps running by voice from one turn to the next. The button is how a user leaves voice mode, the beta feature that is started from the sound wave symbol in that same corner of the window.